A credit research team is reviewing the connector configuration of Claude for Financial Services. Their developer, Lena, wants the exact addresses for six data providers so she can check them against the file.

Connectors in Anthropic's anthropics/financial-services repository are MCP servers that link Claude to data, each reached at a URL. The repository lists these:

- Daloopa: `https://mcp.daloopa.com/server/mcp`
- Morningstar: `https://mcp.morningstar.com/mcp`
- S&P Global: `https://kfinance.kensho.com/integrations/mcp`
- FactSet: `https://mcp.factset.com/mcp`
- Moody's: `https://api.moodys.com/genai-ready-data/m1/mcp`
- MT Newswires: `https://vast-mcp.blueskyapi.com/mtnewswires`

Two entries do not carry the provider's name in the domain: S&P Global is on `kfinance.kensho.com`, and MT Newswires is on `vast-mcp.blueskyapi.com`. Lena will find the connectors in `plugins/vertical-plugins/financial-analysis/.mcp.json`. MCP access may require a subscription or API key from the provider.